Which models did Anthropic retire from Claude Platform on November 6, 2024? Two groups of early models were covered. A developer dusting off a prototype from that period should check whether it targets either one, since both were retired on that date: the Claude 1 models and the Instant models.